**The balance sheet layout in the financial-statements skill**

The `financial-statements` skill, part of the finance plugin in Anthropic's knowledge-work-plugins GitHub repository, supplies a reference format for the balance sheet. It separates current items, which the skill describes as those expected to be realized, consumed or settled within 12 months (or the operating cycle if longer), from non-current items.

Five lines make up current assets: cash and cash equivalents, short-term investments, accounts receivable (net), inventory, and prepaid expenses and other current assets. Six follow as non-current assets: property and equipment (net), operating lease right-of-use assets, goodwill, intangible assets (net), long-term investments and other non-current assets. A total assets line comes after both groups.

On the liabilities side, three obligations appear in both groups. Deferred revenue, long-term debt and operating lease liabilities each have a current portion and a non-current line. Current liabilities also include accounts payable, accrued liabilities and other current liabilities, while the non-current group ends with other non-current liabilities.

Stockholders' equity is the last group, and the format closes with a combined total:

```
Stockholders' Equity
  Common stock
  Additional paid-in capital
  Retained earnings (accumulated deficit)
  Accumulated other comprehensive income (loss)
  Treasury stock
Total Stockholders' Equity

TOTAL LIABILITIES AND STOCKHOLDERS' EQUITY
```

This layout is reference material rather than financial advice. The skill says qualified financial professionals should review statements before use in reporting or filings.